An eval of a Claude app usually begins with only a `baseline` variant, and further versions such as `v1` and `v2` arrive once someone starts trying changes, for example through `/claude-api hillclimb`. A runner built for one version would need restructuring at that point. The Claude API skill's template avoids this by accepting the variant on the command line through `--variant`, alongside `--model`, `--reps` and `--timeout-s`. The template that provides these four flags is `runner-scaffold.mjs`.